Everything seemed fine in Tomás's trial: Claude finished its turn in Claude Desktop without complaint. Still, the fintech SRE can't tell whether his LLM gateway delivered any safety decision from the model provider.

He was testing Auto mode checks, in which the provider reviews Claude's actions and returns verdicts. His diagnostic report's `cli-diagnostics-log.txt` shows only a `requested` line for `cli_api_auto_mode_server_check`. With a finished turn, that means no action in the turn got a verdict.

Tomás checks the gateway's logs for errors on the requests that asked for the review. A `500` or `502` is handled like the `beta_rejected` reason: he finds out whether the gateway or the provider refused, and if the gateway did, he has it accept both `dangerous-tool-use` beta values and the `safeguards` field. If there are no errors, he starts a new session and asks for an action that Auto mode reviews, such as fetching a web page.